**How house rules are presented to Claude**

Marek leads a game studio's tools team. Their repository has a CLAUDE.md file, which holds project instructions for Claude, and their build assistant runs on the Claude Agent SDK. A colleague suggested opening the file with a capitalized paragraph insisting that these rules outrank whatever Claude would normally do.

Claude Code already supplies that framing. It delivers the CLAUDE.md files that the `settingSources` option loads as a system reminder, a message that it adds to the conversation and not to the system prompt. It introduces those files with a line telling Claude that the instructions override default behavior. Marek can spend the file on the rules themselves, such as naming conventions and folder layout, and check that `settingSources` includes `'project'` so that the project's CLAUDE.md is loaded.